**Q: My `.claude/settings.local.json` isn't in git, so why did Claude Code hold its allow rules in a folder I hadn't trusted yet?**

Claude Code runs git to learn whether the file is yours or repository-supplied, and it runs git only once the folder is trusted. That means you accepted the trust dialog for it or for a parent directory whose trust extends to it, or you're in a `-p` or SDK session, which counts as accepted.

Until then, outside your configuration home (your home directory, or one whose `.claude` subdirectory is `CLAUDE_CONFIG_DIR`), the rules are held like project settings. After the check, Claude Code applies the rules of an untracked file, or of a file in a directory outside any git repository, even if you haven't trusted that exact folder.